After a user removes a conversation in claude.ai, Anthropic's Compliance API keeps serving the chat record instead of answering 404. What disappears is the message content and, usually, the attached files, generated files and artifacts. An integration can therefore fetch the chat successfully while getting not-found errors for its files. The sign that a user deletion took place is a value in the chat's `deleted_at` field.